A coding agent that had been producing frontend-only apps began building shared → infra → backend → frontend, the intended order, once its prompts rewarded completing phases instead of describing how it would be graded. That result is reported in CLAUDE.md of riv2025-long-horizon-coding-agent-demo, Anthropic's archived AWS re:Invent 2025 demo, whose configuration dated 2026-02-26 names the model `us.anthropic.claude-opus-4-6-v1`. The change is the phase-ordering fix for issue #17, made in commit `8dfdae7`.